**Chat, video and scheduled callback compared in the Zoom plugin's iOS patterns**

The Zoom Contact Center iOS examples in the partner-built Zoom plugin (part of Anthropic's knowledge-work-plugins repository) treat three channels with nearly the same Swift code. Each begins with a `ZoomCCItem()`, the object that configures a channel, and passes it to that channel's service. The differences are few.

| | Chat | Video | Scheduled callback |
|---|---|---|---|
| `sdkType` | `.chat` | `.video` | `.scheduledCallback` |
| Identifying field on the item | `entryId` | `entryId` | `apiKey` |
| Calls `login()` | Yes | No | No |

Scheduled callback is the exception on identification. Where chat and video items are given an `entryId`, it is given an `apiKey`:

```swift
let item = ZoomCCItem()
item.sdkType = .scheduledCallback
item.apiKey = callbackApiKey

let scheduled = ZoomCCInterface.sharedInstance().scheduledCallbackService()
scheduled.scheduledCallbackDelegate = self
if scheduled.status == .initial {
    scheduled.initialize(with: item)
}
```

Chat is the exception on login. Its pattern follows `chat.initialize(with: item)` immediately with `chat.login()`, and both calls sit within the status check. Video and scheduled callback initialize and leave the block with no `login()` call, as the snippet above shows for the callback case. Video therefore shares its identifier with chat and its lack of a login step with scheduled callback.

What the three have in common is the order and the guard. Every pattern assigns the service's delegate first, then tests `status == .initial`, and calls `initialize(with: item)` only if that test passes.